**If a schema fails as a tool input, should I move it to a JSON response instead?**

*I have a schema that Claude rejects on a tool marked `strict: true`. Would it go through if I asked for the same shape as a JSON output?*

Don't expect the API's rules to change. Structured outputs on the Claude API come in two forms, JSON outputs and strict tool use, and both share one set of JSON Schema limitations and one grammar pipeline. Standard JSON Schema is the starting point, with certain features excluded, and a feature excluded for one form is excluded for the other. Fix the schema itself. Also check which model you call, because some rules and limits are different on Claude 5.5 and earlier models.